**`MeetingManager` in the Zoom plugin**

`MeetingManager` is an example JavaScript class in the partner-built Zoom plugin (anthropics/knowledge-work-plugins) that is constructed with an access token and wraps the meeting lifecycle in four methods. `createScheduledMeeting` creates a meeting. `updateMeetingTime` changes only `start_time`. `cancelMeeting` deletes the meeting, passing `schedule_for_reminder: true`, which is meant to send a cancellation email. `getUpcomingMeetings` lists all meetings and keeps those whose `start_time` is later than now.

```javascript
const manager = new MeetingManager(accessToken);

const meeting = await manager.createScheduledMeeting(
  'Team Standup',
  '2025-03-15T10:00:00Z',
  30
);
await manager.updateMeetingTime(meeting.id, '2025-03-15T14:00:00Z');
const upcoming = await manager.getUpcomingMeetings();
await manager.cancelMeeting(meeting.id);
```